# Questions and answers: how an MCP subscription ends

These answers describe `subscriptions/listen` in Model Context Protocol (MCP) specification version 2026-07-28.

**Why does ending a subscription need its own rules?**
An ordinary request is a one-off exchange. `subscriptions/listen` instead opens a long-lived stream of notifications from server to client, and that stream is designed to stay open until the client cancels it.

**How does a client cancel over HTTP?**
It closes the SSE (Server-Sent Events) stream.

**How does a client cancel over stdio?**
It sends `notifications/cancelled` and references the ID of the `subscriptions/listen` request. If the subscription was opened with `"id": 1`, the cancellation refers to request `1`.

**Can a subscription end without the client asking?**
Yes, it can end in two further ways. The server may tear it down, with shutdown as the typical example. It also ends when the transport beneath it closes, whether by HTTP timeout, TCP disconnect or stdio process exit.

**How does the client distinguish a deliberate ending from a dropped connection?**
The signal is the JSON-RPC response to the original `subscriptions/listen` request. A server that ends the subscription itself SHOULD send a successful result with `"resultType": "complete"` before it closes the stream. Receiving that response tells the client that the closure was clean. An abrupt transport drop carries no response, so a transport that closes without one points to an unexpected disconnect.

**Is the client required to reconnect after an unexpected disconnect?**
No. The specification says that the client MAY treat the missing response as a trigger to reconnect, which leaves the choice with the client.